**Decision guide: whether Devkind's Search Quality Rater fits a content review**

A team browsing the Claude plugin marketplace for help in assessing content can check Search Quality Rater against four questions. The answers below follow the plugin's marketplace listing.

**Which standard should the content be measured against?** Search Quality Rater is built around one named standard, Google's Search Quality Rater Guidelines. A team that wants its content judged by those guidelines matches the plugin's stated purpose.

**Which ratings are needed?** Three ratings drawn from Google's guidelines are covered: E-E-A-T, Page Quality and Needs Met. An editor who wants a Page Quality rating for an article, for example, is asking for something that the plugin lists.

**What form should the result take?** The plugin provides structured scoring together with a cited rationale. This suits a reviewer who wants the reasoning and its citations alongside the score.

**Who made the plugin?** Although its name echoes the title of Google's guidelines, Search Quality Rater comes from Devkind. In the Claude marketplace, the plugin is marked "Anthropic verified".